**When comparing models on tau2-bench for the "Picking the Right Model" workshop, I only change the agent's model and leave the fake customer alone, right?**

Yes. The setup guide for Anthropic's workshop says to swap `--agent-llm` for each cell in the grid of configurations and to keep `--user-llm` fixed on Haiku, meaning `anthropic/claude-haiku-4-5`. In tau2-bench an agent converses over multiple turns with a simulated user, and `--user-llm` sets the model that plays that user. Holding it on Claude Haiku 4.5 makes the simulated user a constant across the sweep.

```bash
tau2 run \
  --domain airline \
  --agent-llm anthropic/<MODEL_UNDER_TEST> \
  --user-llm anthropic/claude-haiku-4-5 \
  --num-tasks 20 \
  --num-trials 1
```

The `--agent-llm` value is the one to replace from cell to cell.